**Reading one session thread as a transcript**

To follow a single thread of a Claude Managed Agents session from beginning to end, collect that thread's OpenTelemetry spans and put them in order of start time. The ordered spans then read like a transcript. Collecting them requires the session thread ID, since a session with multiagent orchestration on can have more than one thread. The span attribute that carries the thread ID, and the one to group by, is `gen_ai.conversation.id`.